Accepting 30-day retention is one way to use Covered Models, the models that demand that retention period unless you qualify for zero data retention. If you call Claude through Microsoft Foundry, skip the Claude Console steps, because they are the wrong procedure for Foundry. The instructions you need are on support.claude.com, in the support article titled "Data retention practices for Covered Models."